From VMs and App Service to AKS pods with Entra Workload Identity, endpoint selection can be left to a library. A workload that calls the Claude API asks for a Microsoft Entra token scoped to `api://<APP_ID>/.default`, using the client ID of the Claude API audience registration, and hands the result to the Anthropic SDK option for identity tokens (`identityTokenProvider` in TypeScript, for example). This route is meant for workloads that already depend on the Azure Identity client library, and the credential to use is `DefaultAzureCredential`.